Under the `ncr-writeup` skill in Anthropic's Claude for Manufacturing plugin, a nonconformance report (NCR) addresses all five containment locations, the places where suspect parts can physically be: `installed_at_customer`, `at_customer`, `in_transit`, `wip_at_machine` and `finished_goods`. A location with a zero quantity is still included. The skill's reason is that an omitted location reads as "none there" rather than "not checked," and it adds that `checked: false` is not the same as `qty: 0`.